A developer deploying an inventory-forecasting agent for a bicycle retailer has to write outbound firewall rules for the agent server. His stopgap is to allow all outbound traffic, and he wants to replace it with a short list of hosts.

A self-hosted Claude Managed Agents server makes this practical because it connects only to a fixed set of destination types. Four of them form the core:

- The inference provider, the service that answers the server's model calls.
- The server's database.
- The services that issue the server's credential for model calls, if the server gets that credential from a service.
- A cloud provider's service for listing models, if the inference provider lists its models on a separate service.

The last two are conditional, so he adds them only where they apply. The remaining destination types depend on what he allows, lists or configures, such as MCP servers, Git hosts, or an OpenTelemetry collector.